An internal reviewer is about to approve turning off a chain in TRES Finance and asks what "off" really means for the data pipeline. She wonders whether some data keeps flowing.

In the `setPlatformCollectionStatus` mutation of the TRES MCP GraphQL API, the `enabled` flag has two outcomes, as the tres-settings-management skill of the TRES Finance plugin for Claude Code describes them. With `enabled: true`, the platform is collected in commits, corresponding to FULL. With `enabled: false`, the platform is fully skipped, corresponding to SKIP_ALL. An entry like the following therefore stops collection for Polygon altogether:

```graphql
{ platform: POLYGON, enabled: false }
```

The skill lists `commitStrategy: SKIP_ALL` among its high-risk changes, noting that it fully disables a platform's data pipeline.